`{type: "agent", id: agent.id, version: agent.version}` is the typed hash form of the `agent:` argument to `client.beta.sessions.create` in the Ruby SDK. It identifies a Claude Managed Agents agent (beta) by ID and by version, and the agent must already exist. For an agent that declares MCP servers, the hash appears next to the environment ID, the `async_tools:` setting and the vaults holding the MCP credentials.

```ruby
session = client.beta.sessions.create(
  agent: {type: "agent", id: agent.id, version: agent.version},
  environment_id: environment.id,
  async_tools: {type: "enabled"},
  vault_ids: [vault.id]
)
```